**`pivot.claude.ai` and `claude.ai/api/` in the Claude for Microsoft 365 add-in**

`pivot.claude.ai` serves the interface of the Claude for Microsoft 365 add-in, and `claude.ai/api/` is where the add-in evaluates feature flags. The add-in contacts both even when inference runs through the organization's own infrastructure. These connections transmit operational telemetry, such as which features are used, performance timings and error rates, so that Anthropic can maintain and improve the add-in. Prompts and Claude's responses are not sent over them. For members of an organization that manages the add-in from the Enterprise Admin Console, the connections also carry account details.